A contributor who wants to add a review rule for hand-written code in the Anthropic SDK for Rust puts it under the heading "This repository's own rules". The rest of the review instructions come from a generator, so edits elsewhere go into that generator instead. Together these instructions sort findings into two lists: those reported as "Important" along with functional bugs, and those left unreported. The file that holds them is REVIEW.md, in the anthropic-sdk-rust repository that Anthropic keeps on GitHub.